**Loading many cost codes onto a tag key's list at once**

To add a large set of codes to a Claude Enterprise project tag key (a category such as `cost_code`) in one step, ask an organization owner to do it in claude.ai. Owners can import a CSV file from the tags page (`claude.ai/admin-settings/tags`). The programmatic route, the beta Admin API's request for adding a project tag value, handles a single value each time, so 50 new codes would take 50 requests.